The Clarify listing in the Claude marketplace makes two statements about how the plugin handles a user's data in the Clarify CRM (customer relationship management) system. First, the data is retrieved in real time. Second, permissions are respected. In the listing's own words: "Your Clarify data is retrieved in real-time, and permissions are respected."